**Experiment plan: raising a budgeted research agent to `xhigh` effort**

*Setup.* The agent runs Claude Opus 5.6 on the Messages API with adaptive thinking and a task budget, the beta advisory token allowance for a full agentic loop (header `task-budgets-2026-03-13`). It currently uses `high` effort.

*Hypothesis.* Reviewers say individual steps are reasoned too shallowly, while coverage of the task is fine. That points to effort, which governs how deeply Claude reasons at each step. The task budget governs something else, the total amount of work across the loop. Effort sets depth and the budget sets breadth, and the two work together.

*Precondition.* At `xhigh` or `max` effort, `max_tokens` should be 64k or higher. It caps each request separately, and Claude needs that space to both think and act.

*Confound to control.* Thinking is paid for out of the task budget, and adaptive thinking scales down as the remainder falls. Reusing a budget sized at `high` effort could therefore blur the result, so we measure again.

*Procedure.*

1. Select a representative set of research tasks.
2. Run them at `xhigh` effort with `task_budget` removed.
3. For each task, total `usage.output_tokens` over all requests in the loop. This captures text, thinking and tool calls.
4. Add the tokens of every tool result the client appended between requests, which that field does not include.
5. Set `task_budget.total` to the 99th percentile of the per-task totals.
6. Rerun with the budget on, compare behavior, and adjust it up or down.

*Output.* The experiment yields a budget derived from this agent's own task-length distribution at the new effort level, along with notes on any behavior change.